Placing streamed pieces into the right slot of a Claude Message depends on each block's `index`, which matches its position in the final `content` array. The number of incremental updates per block varies and can be zero. Server tool results like `web_search_tool_result` come complete, as does a server-side fallback's `fallback` block. So do `redacted_thinking` blocks, except when the request asks for token estimates. In a Messages API stream, those updates are `content_block_delta` events, and they are enclosed by `content_block_start` and `content_block_stop`.